Compaction on demand lets your code decide when the Claude SDK's beta tool runner compacts its conversation. Calling the helper makes the runner compact before its next turn, and the call needs a beta header. Python names it `compact_before_next_turn()`, Ruby `compact_before_next_turn`, TypeScript, Java and PHP `compactBeforeNextTurn()`, and C# and Go `CompactBeforeNextTurn()`. It can't be used while the runner's `context_management` holds a `compact_20260112` entry, which enables compaction at a token threshold, so each runner uses one kind.